**Checking what qualifies for lower latency on Anthropic-managed Google Cloud**

Oleksandr leads a robotics team that buys Claude through Claude Models on Google Cloud (Anthropic managed). A demo is days away, and he wants Claude Code to respond faster while the team debugs. Half of them work in the terminal, and half in the Code tab of Claude Desktop.

Fast mode suits tight deadlines, making supported models up to 2.5x faster at a higher cost per token. On this provider it can be turned on for Opus 5.5 and later and for Fable 5.2. It requires Claude Code v2.1.352 or later, and Opus 5.6 raises that to v2.1.354 or later.

The Desktop users face a limit: on Claude Models on Google Cloud (Anthropic managed), fast mode isn't available in the Code tab of Claude Desktop. Oleksandr asks anyone who wants the extra speed to use a terminal session and run `/fast` each time.